The office copier at a sign-printing shop already emails its scans, so the shop's only developer borrowed its mail details for the quote-drafting agents. After the restart, `docker compose ps cma-server` never showed `healthy`. The borrowed block included `port: 465`.

That number is the cause. A self-hosted Claude Managed Agents server connects to an SMTP server through STARTTLS and nothing else, and it won't start at all if `mail.port` (`CMA_MAIL__PORT`) is `465`. The fix is a port where the SMTP server offers STARTTLS with a certificate that the Managed Agents server trusts. For port `587`, the default, he can simply drop the line:

```yaml
mail:
  host: smtp.example.com
  from: cma-server@example.com
  recipients:
    - alerts@example.com
  username: mailer
```

He then runs `docker compose up -d --force-recreate cma-server` and checks the status again.